# Before and after: rewriting compaction instructions for a puzzle game

A word-puzzle app runs on Claude Opus 5.6 with a dictionary tool, and its system prompt holds the answer along with a rule never to reveal it. Long games are shortened with on-demand compaction, the Claude API beta (header `compact-2026-09-04`) in which a request with the `compaction` parameter returns a summary block.

**Before**

```json
{"compaction": {"type": "summarize", "instructions": "Summarize the game."}}
```

A non-blank `instructions` string discards the API's own summarization prompt completely, so these three words are the only direction left. They name nothing to preserve and do not forbid tools. If the model calls the dictionary, the response has `stop_reason` `"tool_use"` and no summary. Also lost are the protections of the default prompt on Claude Opus 5.6 and Claude Sonnet 5.6, which tells Claude to leave out values that the system prompt or system messages mark as not to be revealed.

**After**

```json
{
  "compaction": {
    "type": "summarize",
    "instructions": "Summarize the game. Keep every guess the player made and every hint given. Leave out values the system prompt or system messages say not to reveal, but keep the rule protecting each one. You may include what the player shared. Do not call tools; respond with the summary text only."
  }
}
```

The summarizer reads the entire conversation, earlier thinking included, under either version. The answer might still reach the summary, so the app never displays it to players.

Length has limits as well. `instructions` accepts at most 16,384 characters. When the summarization prompt finds no room, the call stops with `"model_context_window_exceeded"`, and the remedy is shorter instructions or fewer messages. A `"max_tokens"` stop is a different problem: the summary was truncated and the output limit must rise.